**Which Fusion operations can I run from inside Claude?**

The Autodesk Fusion listing in the Claude marketplace gives three examples under the feature it calls live command execution: creating primitives, applying modifications, and querying design data. They are introduced with "such as", so they illustrate the kind of operation on offer and aren't presented as a complete list. The Fusion MCP server, the connection between Claude and a live Autodesk Fusion session, executes these operations without you leaving Claude. Two of the examples change the model, while querying design data asks Fusion for information about the design.